A `TypeError` raised while constructing an Anthropic Python SDK client after an upgrade from `0.x` to v1 can mean that a custom HTTP client still comes from the old `httpx` package. Version 1 runs on `httpx2`, and it refuses an old `httpx.Client` or `httpx.AsyncClient` given as `http_client=` immediately, when the SDK client is created. Building the HTTP client from `httpx2`, for example with `import httpx2 as httpx`, resolves it.